**Q: Planning next year's roadmap. How long can we count on `claude-mythos-5` staying available?**

Retirement of Claude Mythos 5 will come no sooner than June 9, 2027. Read that as the earliest possible date and not as a scheduled shutdown day. It falls one year after the model's release, which was on June 9, 2026. The lifecycle status of Claude Mythos 5 is "Active (verification required)", meaning the model is in service for organizations verified through Anthropic's verification programs. For a roadmap that extends past June 2027, keep in mind that Claude Mythos 5.2 is the current Mythos model and that a migration guide covers the move from Claude Mythos 5.